A delivery-dispatch assistant written in Go recovers on its own when a stored conversation expires, but two other errors still surface in the dispatcher's console. The developer would rather have one of them drop back to ordinary requests.

The SDK thread helper for message threads (beta, header `message-threads-2026-08-12`) passes `thread_fingerprint_mismatch` and `thread_unsupported_request` errors to the calling code. The first is a 400 error returned, for example, when a continue request adds or drops `fallbacks`.

To carry on without `thread` after `thread_unsupported_request`, set an option when creating the helper. In Go, set `UnsupportedRequestBehavior` to `BetaMessageThreadUnsupportedRequestBehaviorContinueUnthreaded`. C# sets `UnsupportedRequestBehavior` to `ContinueUnthreaded`. Python sets `unsupported_request_behavior` to `continue_unthreaded`, and Ruby sets it to `:continue_unthreaded`. TypeScript and PHP set `unsupportedRequestBehavior` to `continue_unthreaded`, and Java sets it to `CONTINUE_UNTHREADED`.